# Briefing: Atlan's Analytics Agent plugin for Claude

Analytics Agent is a plugin in the Claude marketplace. Atlan makes it, and the marketplace files it under two categories, Data and Databases. Its purpose is to build an agent that answers data questions, and a user can build that agent on a demo or on their own data.

**Developer tier.** The plugin is marked Verified. In the Claude marketplace, that tier means the plugin comes from a developer whose identity Anthropic has verified.

**How it works, according to Atlan.** Atlan's listing describes the work as a sequence:

1. The plugin extracts the context held in the user's dashboards and past queries.
2. It adds detailed information to that context.
3. It validates the context.
4. The user stores the context locally or saves it to Atlan Trident.
5. The user asks it questions and builds a dashboard.

The first three steps belong to the plugin, and the last two belong to the user.

**Helper agents.** Atlan states that the plugin can run helper agents in the user's session when the user starts a build or an accuracy check. The plugin announces this before it does so. The listing's wording is: "When you start a build or an accuracy check, I can run helper agents in your session, and I say so first."

**Contents.** Six skills are included: `accuracy-check`, `analytics-ask`, `analytics-build`, `analytics-demo`, `analytics-toolkit` and `eval-generation`.